**How to test a Zoom webhook on your own machine**

These steps follow the testing guide in the Zoom plugin for Claude (partner-built folder, Anthropic's knowledge-work-plugins repository). The tunnel tool it recommends is ngrok, which exposes a local webhook server to the internet for testing.

1. Install ngrok, start the server, and open the tunnel from a second terminal.

```bash
npm install -g ngrok
node server.js  # Running on port 3000
ngrok http 3000
```

2. Read the forwarding address that ngrok prints, for example `https://abc123.ngrok.io`. Add `/webhook` to it and enter the result as the webhook URL in Zoom Marketplace.

3. Make the server answer Zoom's validation challenge, which Zoom requires. On an `endpoint.url_validation` event, hash `payload.plainToken` with HMAC-SHA256, keyed with the webhook secret, and return the token along with the hex digest:

```javascript
if (req.body.event === 'endpoint.url_validation') {
  const hashForValidate = crypto
    .createHmac('sha256', ZOOM_WEBHOOK_SECRET)
    .update(req.body.payload.plainToken)
    .digest('hex');

  return res.json({
    plainToken: req.body.payload.plainToken,
    encryptedToken: hashForValidate
  });
}
```

4. Exercise the handler by posting a mock `meeting.started` event with curl. Every value below is sample data.

```bash
LOCAL_WEBHOOK_BASE_URL="http://YOUR_DEV_HOST:3000"

curl -X POST "$LOCAL_WEBHOOK_BASE_URL/webhook" \
  -H "Content-Type: application/json" \
  -H "x-zm-signature: v0=test" \
  -H "x-zm-request-timestamp: $(date +%s)" \
  -d '{
    "event": "meeting.started",
    "payload": {
      "account_id": "abc123",
      "object": {
        "id": "123456789",
        "uuid": "abcd-1234-efgh",
        "topic": "Test Meeting",
        "host_id": "xyz789"
      }
    }
  }'
```

This request goes straight to the local base URL, so the handler can be checked without going through the tunnel.